**What should I expect on screen for each line when rfq-to-quote pauses for my review?**

That pause is Gate 3, the estimator's checkpoint in Claude for Manufacturing's rfq-to-quote skill. Among the items shown per line are:

- the path that ran and the model's document reference, or a note that features were hand-entered, or that no model was built and why
- the drawing revision every feature was read from
- the tolerances as read, each with its reading basis and source
- the datums, stated and inferred, with the inferred ones named
- the stock and its fit check, with any flag
- the operation list, setup by setup, with its assumptions
- the integrity result
- `questions_for_estimator`

You confirm or correct these before hours are derived.